A code-review bot has hundreds of lines that build requests for the first-party Claude API and parse the replies. Its maintainer is told to move it under the company's AWS account and budgets weeks for a rewrite.

The job is smaller with Claude Platform on AWS. It serves the Claude API at `/v1/{endpoint}`, so requests and responses keep the shapes the bot already handles. Three things change:

- The base URL becomes `aws-external-anthropic.{region}.api.aws`.
- Authentication moves to AWS credentials or an API key generated in the AWS Console.
- Inference and resource requests carry the `anthropic-workspace-id` header.

The Anthropic SDK offers a separate client class for this platform, in beta; in TypeScript it is `AnthropicAws`. Some platform features differ from the first-party Claude API, so the maintainer should confirm that those the bot depends on are supported.